**Q: I finished the claude.ai sign-in, yet Claude Code printed "Couldn't save your login". It worked earlier today on this Mac. Am I logged in or not?**

You aren't. You signed in with claude.ai, but Claude Code couldn't write the login to its credential store, so the login didn't complete.

On macOS, one cause is the login keychain locking, for example when the Mac sleeps or sits idle, after Claude Code has already read or saved credentials in it during the same session. One form of the message points to this:

```text
Couldn't save your login. If your Mac's keychain is locked, unlock it and log in again.
```

Unlock the login keychain and run `/login` once more.